**On-call handoff: Ruby summarization service on the Claude API**

**Item 1: long jobs ending with no reply.** Three jobs with a large `max_tokens` value timed out, and nothing came back from Anthropic. The likely cause is the network, since some networks drop idle connections after a variable time. The Anthropic SDK already sets a TCP keep-alive socket option, and that measure reduces the impact only on some networks. Our one script that calls the API directly should set the option itself.

**Item 2: planned fix.** Long-running requests, especially those over 10 minutes, belong on the streaming Messages API or the Message Batches API. Jobs that nobody waits on will move to batches, where we poll for results and need no uninterrupted connection. Interactive jobs will stream. The SDK can consume the stream and return the complete `Message` object, the same one a non-streaming call gives. Remember that the SDK validates non-streaming Messages API requests against a 10-minute timeout they are not expected to exceed.

**Item 3: a 400 on thinking blocks.** The message says the blocks "must remain as they were in the original response." Someone suggested setting `prefix_mismatch_behavior`, which might not clear it. The prefix check is another failure, and its error says a block is bound to a different conversation. Compare the blocks we send with the blocks the API returned.

**Item 4: logging gap.** Failed calls are traceable because the Ruby SDK error has `request_id`. Successful calls are not yet logged. Ruby, unlike the other Anthropic SDKs, reads the request ID and headers such as `anthropic-workspace-id` through middleware, so that work is still open.